Not every mid-run adjustment is available in every language of Claude's beta tool runner, the SDK helper that automates tool use. Check your SDK before planning to add messages, redo a turn, or alter a tool result ahead of its first send, because support for those differs. Raising or lowering the output token limit during the loop is allowed. And when the history has grown too long, the way to reduce it is compaction.